Access Transparency leaves out Claude for Enterprise and Claude Apps, a group made up of claude.ai Enterprise seats, Claude for Work, Cowork and Claude in Chrome. It also leaves out the Claude consumer products: the Free, Pro, Max and Ultra plans. The feature's audit record of human views by Anthropic personnel is meant for covered prompt and response content from the Claude Messages API and Claude Code sessions.